An operations lead named Dana built a plugin for Claude Code with a skill, a formatting hook, a log monitor and a color theme. The sales and support staff, who work on claude.ai and in Cowork rather than in a terminal, asked to use the same package, and Dana assumed it would load for them exactly as it does for her.

That assumption does not hold. When a plugin's users are on claude.ai or in Cowork, a different set of components loads there than in Claude Code. Components are the parts a plugin is built from, such as skills, agents, hooks and MCP servers.

Seeing a component work in her own Claude Code session therefore does not tell Dana whether it loads for those colleagues. Before promising them a feature, she looks up each component type in the plugin component support table and plans around what loads on claude.ai and in Cowork.